**Inherited connectors: changing one**

An inherited connector in Claude for Government is one that comes from a level above, such as the tenant; connectors link Claude to a service's Model Context Protocol (MCP) server. An administrator can change it for the members at their own level by clicking **Add connector** and creating a connector with the same name. This is not possible if a level above has locked the **Connectors** card. The inherited connector's details and stored secret are not copied, so the server address, authentication, and tool policy have to be entered again.